Not every thinking-related adjustment on the Claude API costs a cache hit. Tools, the system prompt and messages all remain in the prompt cache if the developer writes extra guidance into the newest user message, or spells out a thinking or effort value that equals its default. The cache also survives in full under two named features: a change to the `display` setting for thinking, and appended per-message effort.